**Q: What kinds of data questions can Claude Tag actually handle in Slack?**

Claude Tag answers data questions right in the Slack thread, and it does so in three ways. First, it can run a query against a connected data warehouse, such as BigQuery or Snowflake, and return a chart. Second, it can post scheduled metric reports, such as a chart of yesterday's numbers every morning. Third, it can build charts from the channel's message history alone, for example weekly request volume in a triage channel.

The warehouse charts need a data warehouse connection on the channel. Charts made from channel history need no connection. In every case you ask by mentioning `@Claude` in a Slack message.